**What an authorization server must refuse to do during connector sign-up**

Much of the work in letting people sign up from a Claude connector consists of declining to act. Signing in with Claude is a beta service, and the four refusals below apply to the authorization server that holds Claude's saved authorization request while it identifies the person through `auth.claude.com`.

*It refuses to forward a callback that it can't verify.* If `iss` is wrong or missing, the browser goes to an error page on the product's own site and never to Claude's `redirect_uri`. A returned `state` gets the same treatment when it corresponds to no saved request from Claude and to no flow that the product started.

*It refuses to link on an email match that needs a login.* A Claude account's address can match an existing account that the person must log in to first. The server keeps Claude's request and asks for a new login. Logging in to the matching account links it, and the flow resumes at the permission screen, where the person allows the client access. Logging in to some other account links nothing.

*It refuses to attach an identity to a leftover session.* A server may treat a logged-in person as logged out. If that person then signs in as someone else, the `sub` from the ID token must not be written to the account that the browser was already logged in to. The server picks which account to use, logs the person in to it, and names it on the permission screen.

*It refuses to finish late.* Once more than 30 minutes have passed since Claude's request was saved, Claude rejects the redirect. The server skips it and asks the person to connect again from Claude.